**Evidence behind the Fusion check in a claude-for-manufacturing geometry estimate**

To show what a Fusion document held on either side of a design step, a geometry estimate in the claude-for-manufacturing plugin can carry the body names exactly as Fusion listed them, the sketch names, and a zoned timestamp for the check. None of this evidence is marked required: the contract labels each item "Degrades" and lets it be null. The bodies go in `bodies_before` and `bodies_after`, the sketches in `sketches_before` and `sketches_after`, and the time in `checked_at`, all nested inside the object called `document_integrity`.